A developer searching `client.chat.completions.create` for a way to enable Claude's thinking will find no dedicated argument, since the OpenAI SDK defines none. With Anthropic's OpenAI SDK compatibility layer, the setting travels as an additional key in the body of the request. For Claude Sonnet 4.6, Python code supplies that key with `extra_body`, using an OpenAI `client` pointed at `https://api.anthropic.com/v1/`:

```python
response = client.chat.completions.create(
    model="claude-sonnet-4-6",
    messages=[{"role": "user", "content": "Who are you?"}],
    extra_body={"thinking": {"type": "enabled", "budget_tokens": 2000}},
)
```